**If I let the Zoom Video SDK draw the video into my Windows window, how much CPU does rendering cost, and what happens when the user drags the window bigger?**

That path is the Canvas API, where you call `subscribeWithView` with your window handle and the SDK does the rendering. The partner-built Zoom plugin's Windows Video SDK guide, in Anthropic's knowledge-work-plugins repository, claims zero CPU overhead for rendering on this path and says that the SDK handles all optimization. Resizing is covered as well, since the guide states that the video scales automatically when the window changes size.